An "n/a" in a business pulse means a tool returned nothing, since filling the gap with guesswork or an estimate is forbidden. Errors from connectors are kept out of the body and recorded in the appendix, which lets the delivered results come first. Data pulls also start without a permission question, because invoking the skill is treated as the instruction to run it. All three prohibitions are given to Claude by business-pulse, part of the small-business plugin in Anthropic's anthropics/knowledge-work-plugins repository.